The AGENT-MANAGED group in the report of the entity-compliance skill (corporate-legal plugin, `anthropics/claude-for-legal`) lists entities by country where a local agent handles the filings. Each such line names the agent and says to confirm status directly with them. An entity with no local agent on record is flagged so that one can be added using `--update`. The format is:

```
🌐 AGENT-MANAGED ([N]):
  [Entity] / [Country] / [Filing type] — managed by [local agent]; confirm status directly
  [Entity] / [Country] — no local agent recorded; add one with --update
```